Documents, images and small text files are what users of Claude Desktop Code sessions can download from WSL or an SSH host when an administrator has configured nothing for downloads. Third-party (3P) deployments gained control over this in v5.11492.0, released on 2026-11-12, through a beta setting named `remoteFileDownloads`. Deploying it through an MDM (device management) profile carries a risk of devices losing settings or WSL sessions, so its help should be read beforehand.